# Worked Example: Counting a Full Claude Request on Microsoft Foundry

A developer wants the input size of a request to `claude-opus-5-5` that includes a system prompt, adaptive thinking and one tool. The Claude Token Count API gives that number, as `input_tokens`, without creating the Message. The developer works on Microsoft Foundry and starts from a call written for `api.anthropic.com`.

The host changes first. The Foundry resource name leads the hostname, followed by `.services.ai.azure.com`, and the path is `/anthropic/v1/messages/count_tokens`. The credential changes next: the `Authorization: Bearer` line is replaced by `api-key: $ANTHROPIC_FOUNDRY_API_KEY`. The other two headers, `Content-Type: application/json` and `anthropic-version: 2026-10-21`, stay as they were.

```bash
curl https://$ANTHROPIC_FOUNDRY_RESOURCE.services.ai.azure.com/anthropic/v1/messages/count_tokens \
    -H 'Content-Type: application/json' \
    -H 'anthropic-version: 2026-10-21' \
    -H "api-key: $ANTHROPIC_FOUNDRY_API_KEY" \
    -d '{
          "messages": [{"content": "Hello, world", "role": "user"}],
          "model": "claude-opus-5-5",
          "system": [{"text": "Today'\''s date is 2024-06-01.", "type": "text"}],
          "thinking": {"type": "adaptive"},
          "tools": [{
            "input_schema": {
              "type": "object",
              "properties": {"location": {"type": "string"}},
              "required": ["location"]
            },
            "name": "name"
          }]
        }'
```

The body needed no edits. Foundry's example uses the five fields found in the `api.anthropic.com` example: `messages`, `model`, `system` as an array of text blocks, `thinking` set to `{"type": "adaptive"}`, and `tools`, where every tool has a `name` and an `input_schema`. Both Google Cloud examples use those five as well, and the Google managed one adds `anthropic_version`.

The model ID is also untouched. Foundry, like both Google Cloud routes, shows plain `claude-opus-5-5`, whereas the prefixed form `anthropic.claude-opus-5-5` belongs to the Amazon Bedrock example.